A comprehensive research summary, delivered as a formatted .md artifact, is what a user receives when they want to see similar trials, FDA guidance and published protocols for a device or drug without drafting a protocol. Anthropic's clinical-trial-protocol-skill (anthropics/healthcare repository) produces it by gathering the device or drug details in Step 0, called Initialize Intervention, and then searching in Step 1, called Research Similar Protocols. This two-step path is named Research Only Mode.